**How to write custom questions for a Claude smart report**

On Claude Enterprise plans where smart reports have been turned on, the person creating a report can choose the questions Claude answers while it analyzes a sample of the team's transcripts. The questions can come from a report template, which you can customize, or you can write your own. These steps help you draft questions that stay clear of restricted topics, the subjects that custom questions are not allowed to cover.

1. **Open the report form.** Go to Analytics > Smart reports, click "New report," and fill in the name, date range, and products.

2. **Check edited template questions as well as new ones.** You can't ask custom questions on restricted topics, whether you reworded a template question or wrote one from scratch. This guardrail cannot be disabled.

3. **Remove questions about feelings toward a named person.** Sentiment about people is restricted. A question such as "How does the team feel about Priya?" or "Is Priya's morale low?" falls under it, because the category covers both feelings about a specific named person and that person's morale.

4. **Leave out pay and working-condition talk among coworkers.** The union activity category includes organizing and collective bargaining, and it also includes coworkers discussing pay or working conditions.

5. **Drop anything about beliefs.** Political or religious views are restricted too, so questions can't target them, and sessions Claude identifies as involving them appear without a summary.

6. **Compare with the remaining categories.** Protected characteristics; health and medical; harassment, whistleblower, or legal; and personal life are also restricted.

7. **Aim at the work.** Workstreams, costs, friction, and repeated patterns worth turning into shared skills are what smart reports are built to surface. Click "Create report" when the questions are ready.